**`anthropic-beta: thinking-binding-controls-2026-08-01` lost in transit**

`anthropic-beta: thinking-binding-controls-2026-08-01` is the header that lets the Claude API accept `thinking.block_binding.prefix_mismatch_behavior` on models with preserved thinking, such as `claude-fable-5-1`. A proxy or library sitting between your code and the API might remove it. Two errors point to that. One is the "bound to a different conversation" error still including this sentence:

```text
That setting requires the `thinking-binding-controls-2026-08-01` value in the `anthropic-beta` header.
```

The other is a separate error ending `block_binding: Extra inputs are not permitted`, which can also mean thinking is off.